**Q: Our backend assembles the `messages` array for the Claude API by hand and sometimes trims old turns. Anything to test before we move from Claude Fable 5.1 to Claude Fable 5.2?**

Yes: run the prefix check test from the Claude Fable 5.2 migration guide to find out whether your code edits history. The prefix check is the API's test of whether anything ahead of a thinking block (the `system` prompt, the `tools`, or any earlier message) has changed since the model produced that block. On Claude Fable 5.2, failing it returns a 400 error reading `The block is bound to a different conversation`.

Trimming counts as removing earlier messages. Your code is unaffected if it holds `system` and `tools` constant, only appends to `messages`, and returns every assistant turn exactly as received.